A TypeScript contractor has been told to keep an odd-looking branch from a Python original, and he needs it to get past the compiler's strict mode. He asks whether anyone has handled this before.

The run1-toml example in Anthropic's code-migration-kit-with-claude-code, a port of toml 0.10.2's `encoder.py`, shows one answer. The migration's inventory had a row for encoder.py:260 that explicitly forbade deleting the flatten-loop branch in `TomlArraySeparatorEncoder.dump_list`. Translation A, the version that followed the rulebook, obeyed that row and typed the variable so that the branch survived strict tsc:

```ts
t: Array<string|number|(string|number)[]>
```

The type admits nested arrays as elements. According to the run's difference report, the branch matters when a subclass overrides `dump_value` to return an array, which Python allows. The report noted that the inventory row had anticipated exactly this subclass case.